A genealogy assistant accumulates pages of transcribed parish records in a single chat. One evening it gets stuck: the server says it can't find the conversation, the app resends everything, the next turn fails the same way, and the cycle repeats.

The first half of that recovery is correct for message threads, the beta Messages API feature (header `message-threads-2026-08-12`) that stores a conversation briefly. On a 404 with `thread_not_found`, replay: send the full conversation from the app's own copy in a new create request, with `system`, `tools` and `"thread": {"type": "create"}`, then continue from that response's `id`.

What's missing is an exit. If a continue request returns `thread_not_found` again right after a replay, the API may be unable to store that conversation, for example a very large one. The assistant should then send it without the `thread` field.